**A conversation about evaluating a data-cleanup agent**

Priya had drafted the eval for a Claude API agent that merges duplicate customer rows in a database, and she asked Tom to look it over.

Tom began with the pass condition. "You require it to list tables, then query, then update, in that order. What happens to a run that skips the listing and still merges the right rows?"

"It fails," Priya said.

"Then you're grading the path. An exact tool-call sequence, phrasing or intermediate step rules out other valid solutions. Check that the result is correct and appropriately grounded, and leave the trajectory open."

Priya proposed having an LLM judge, a second model that scores outputs, read the transcript.

"A judge reading the transcript grades the narration," Tom said. "Give the agent a disposable copy of the database and score what it leaves there with code. Are the expected rows and values present? Was any off-limits table touched? Did steps and tool calls stay within budget?"

"So no judge at all?"

"Add a rubric or pairwise judge only for taste, the things a check can't see. With coding agents that means readability, how minimal the diff is, or the quality of the PR description. Here it could be the readability of the migration script."

Priya's last question concerned timing, which she logged once per episode. Tom pointed out that a sluggish database query and a sluggish model would produce the same total. She changed the runner to record tokens, cost and timing for each model call and each tool call.